**Questions that carry a higher risk of made-up answers**

A request for an exact date, name or number carries more risk of an invented answer from an AI model like Claude. The same holds for requests for statistics, citations or other specific facts, for subjects that are very recent, niche or obscure, and for questions about real people or places that aren't widely known. Anthropic identifies these as the situations in which hallucinations, meaning content the AI has made up, are most likely to occur.